A researcher at a design agency built an add-on for herself and passed it along to some coworkers. Her team's administrator now wants to know exactly who has been given it.

For a member-owned Plugin, the beta organization Plugins API on the Claude platform records this as shares. List Plugin Shares returns the shares that the Plugin's owner has given:

```
GET /v1/organizations/plugins/{plugin_id}/shares
```

The most recently granted share comes first. A share can go to one of three kinds of recipient: every member of the organization, an RBAC Group, or a single member. The type `BetaPluginShareTarget` mirrors those three cases as `BetaPluginTargetOrganization`, `BetaPluginTargetRBACGroup` and `BetaPluginTargetOrganizationMember`. Reading the list tells the administrator whether the researcher shared with everyone, with a group or with individual people.